Finding funders for a project, preparing an application by going through the funder's own questions, and drafting it in the language that funder uses are common jobs when seeking a New Zealand community grant. Each has its own built-in prompt in Community Funding NZ, a Claude marketplace plugin made by All Too Human. Using these three prompts is optional, since a plain-English request also works, with the AI calling whichever tools the request requires.